Kwame, a backend developer on the Ultra plan, clicked the refresh icon on his Claude usage overview because the topic percentages looked off. The new version reads differently, and he'd like to put the old wording beside it by downloading his data.

The overview is the Claude monthly recap, available on Free, Pro, Max, and Ultra plans, and the refresh icon regenerates it for the current range. His download won't help with the comparison. When a newer recap for the same months replaces an earlier one, the app hides the earlier one, and the Claude data export doesn't include it. The export, which he can run on the web or in Claude Desktop, carries the newer saved recap instead. If the percentages still look wrong, Kwame can report that with the thumbs feedback on the recap page.